Priya runs infrastructure for a logistics company and suspects that its systems look different from the internet than they do on her diagrams. She wants to know what a stranger could actually reach. Anthropic's post "Preparing your security program for AI-accelerated offense" recommends autonomous external red-teaming for this purpose. The organization points an AI offensive agent at its own perimeter from the outside and gives it no credentials and no access to source code. The agent then does what an attacker would do: it works out what is reachable, fingerprints what it finds, and attempts to chain those findings into a foothold. For Priya, that means withholding logins and repositories on purpose, so the agent starts with neither and has to discover the company's exposed systems for itself.